**Compliance API change of January 5, 2027**

The Compliance API changed what one of its endpoints provides on January 5, 2027. The user preferences endpoint, which was in beta, began withholding the saved instructions of some members. The withholding covered some members rather than all of them, and the data named in this Claude Platform change was members' saved instructions.